**Which AI Companion features am I actually dealing with when I use the Zoom Meeting SDK on Windows?**

Three, going by the AI Companion guide for the Zoom Meeting SDK on Windows, which ships in the partner-built Zoom plugin for Claude in Anthropic's knowledge-work-plugins repository. Its summary table names `SMART_SUMMARY`, `QUERY` and `SMART_RECORDING`, and pairs each one with a short description and the asset it produces. AI Companion is the set of AI-powered meeting features reached through `IMeetingAICompanionController`. According to the same guide, these features need to be enabled in the Zoom account settings, need host privileges to start, and need a meeting in progress (`MEETING_STATUS_INMEETING`).